**Q: Two quick ones on Claude prompt caching. Is flipping thinking on and off per request safe? And will writing out the default effort explicitly cause a miss?**

Flipping is not safe. On all models, toggling thinking between Claude API requests invalidates the messages cache. A change to the top-level `output_config.effort` acts just like a change to thinking parameters. On models that render the thinking configuration ahead of tools and system, those two caches are invalidated as well.

Writing out the default is harmless. Setting `output_config.effort` to the model's own default is equivalent to leaving it out, so you can pin that value in your code and lose no cache hits. Fix thinking and effort settings per route rather than varying them from request to request.